**When the Claude apps gateway misreads an IPv6 client address**

A Claude apps gateway behind a proxy may take an IPv6 client for a different address, or fail to read the address entirely. One possible cause is a proxy that adds a port number to the IPv6 address without enclosing the address in brackets. The fix is on the proxy side: switch off its port option, so that no unbracketed address-and-port entry reaches the gateway in the `X-Forwarded-For` header.